**Claude Motion to Mirage: a briefing on the plugin**

Claude Motion to Mirage is a plugin listed in the Claude marketplace on claude.com, at https://claude.com/marketplace/plugins/claude-motion-to-mirage. Its job is to move a video from one product to another: it takes a video from Claude Motion and imports it into Mirage.

**Purpose.** The listing's tagline reads "Import a Claude Motion video into Mirage". Its longer description gives the reason for the import: "Importing a Claude Motion video into Mirage to edit your videos further." The import therefore serves editing, and that further editing happens in Mirage once the video has arrived there.

**Direction.** The plugin's name states the order of the two products. Claude Motion is where the video comes from, and Mirage is where it goes.

**Tools.** Under its Tools heading, the listing for Claude Motion to Mirage shows a single entry:

```
import-claude-motion-from-url
```

This is the only tool that the plugin provides. Its name begins with the action, import, then names what is imported, Claude Motion, and ends with the words "from-url".

**Adding it.** The marketplace page carries an "Add to Claude" link, which opens in a new tab.